**On-prem server, JSON key from ops. Now what?**

*I'm new to this. Ops gave me a service account key file for a box in our own data center that will call Claude Models on Google Cloud (Anthropic managed). I searched for an Anthropic setting to load it and came up empty.*

Your search came up empty because the SDK client for this offering defines no environment variable of its own for the credential. Use `GOOGLE_APPLICATION_CREDENTIALS`, which belongs to Application Default Credentials (ADC), Google's credential lookup. Point it at the file's path:

```bash
export GOOGLE_APPLICATION_CREDENTIALS=/path/to/service-account-key.json
```

The client then gets its token through ADC using that key file. ADC is the last item the client checks, so a token provider or Google credentials object passed at client creation takes priority.